Does the binding pose persist across seeds and predictors? Does the binder stick to a second copy of itself? Does it refold with no target present? For the lead designs, what are the binding-dead mutants, meaning interface knockouts or charge reversals expected to collapse the prediction? The answers to these four questions, on pose persistence, self-association, refolding alone and binding-dead mutants, are reported together. They make up robustness, the fourth topic of the dossier that the binder-gauntlet skill from the anthropics/life-sciences repository specifies for designed protein binders.